Claude Academy's course "The AI-native SDLC playbook", about bringing Claude into each stage of the software development lifecycle (SDLC), consists of 14 lessons and takes 1.5 hours. Finishing it earns no completion badge. The lessons are not the only format: the full playbook is also available to read as a single page on the Claude blog.